Carlos has written several practice essays and memo drafts this semester. Before meeting his legal writing instructor, he wants to see both the comments on each piece and the mistakes that keep coming back.

He used the law-student plugin from Anthropic's claude-for-legal repository, which saves both kinds of record under `law-student/` in his working directory:

```
irac-sessions/[student]/[date]-[topic].md
irac-sessions/[student]/tracker.md
writing-feedback/[student]/[date]-[assignment].md
writing-feedback/[student]/tracker.md
```

The dated files hold individual session feedback. IRAC essay sessions are named by date and topic, and writing feedback is named by date and assignment. Each student folder also holds a `tracker.md` file for cross-session pattern tracking. Carlos opens a dated file to reread the comments on one piece, and he opens the two `tracker.md` files to see the patterns tracked across his sessions.